The conformance suite for MCP Apps, the Model Context Protocol (MCP) extension for interactive user interfaces, is the means of verification in one success criterion of the MCP Apps Working Group. Under that criterion, conforming hosts implement the documented requirements in four areas: sandboxing, permissions, content security policy, and auditability. The suite verifies that the hosts have implemented them.